**The `multi_file_format=zip` option**

`multi_file_format=zip` is an option of Download Code Artifact Version Content, the endpoint in Anthropic's Compliance API that streams one version of an Artifact.

```
GET /v1/compliance/apps/code/artifacts/{artifact_id}/versions/{version_id}
```

With this option, a version that has more than one file comes back as a ZIP archive of its files. An exception applies to a version of a Claude Doc or a Claude Sheet, meaning an Artifact whose `artifact_type` is `claude_docs` or `claude_sheets`.